`IZoomVideoSDKDelegate`, the event interface of the Zoom Video SDK for Windows, has callbacks for each kind of event. `onSessionJoin` and `onSessionLeave` cover the session lifecycle. `onUserJoin`, `onUserLeave` and `onUserVideoStatusChanged` report user events. `onChatNewMessageNotify` delivers chat messages, whose text is read with `msg->getContent()`. `onUserShareStatusChanged` handles screen share, `onUserAudioStatusChanged` handles audio, and `onError` receives errors. The Zoom plugin's Windows guide shows these among the interface's 80+ callbacks.